During rehearsals, a theater's lighting assistant streams cue changes from Claude Opus 5.6 to the console. Its client gives up after 15 quiet seconds, and when a stream dies it fires whatever part of a cue had arrived.

Both habits need changing when streaming structured outputs (schema-shaped JSON) or strict tool use (`strict: true` tools) on Claude Opus 5.6.

First, output arrives in larger pieces, with up to 30 seconds between events. A 15-second idle timeout can cut off a healthy stream, so raise it beyond that gap.

Second, check each tool call for its `content_block_stop` event. A call without one is unfinished: discard it, don't run it, and don't send it back in the next request. That stream can end with an `error` event, which the client should expect and handle.